`videosdk-nextjs-quickstart`, `videosdk-vue-nuxt-quickstart`, `videosdk-electron-sample` and `videosdk-workshop` are official Zoom repositories for the Zoom Video SDK. The first is a Next.js integration, the second a Vue/Nuxt quickstart, the third an Electron sample and the fourth a workshop project. The Zoom plugin in Anthropic's knowledge-work-plugins repository includes all four in its curated list of samples hosted under github.com/zoom.